**Q: We deploy to Google Cloud, Microsoft Foundry and Amazon Bedrock. Can one environment variable hold the Claude Sonnet 4.6 model name for all three?**

One value covers two of the three. Google Cloud and Microsoft Foundry share an ID, and Bedrock has its own:

| Platform | Model ID |
| :-- | :-- |
| Claude Models on Google Cloud (Google managed or Anthropic managed) | `claude-sonnet-4-6` |
| Microsoft Foundry | `claude-sonnet-4-6` |
| Amazon Bedrock | `global.anthropic.claude-sonnet-4-6` |

On Bedrock, Claude Sonnet 4.6 is served from the `bedrock-runtime` endpoint through the InvokeModel and Converse APIs, which use Bedrock-style IDs. The short form `claude-sonnet-4-6` is also the ID on the Claude API and on Claude Platform on AWS. Give the Bedrock deployment its own value and share one across the rest.